**Fresh project, newest Anthropic SDK, first request to an older Claude model on Bedrock returns 400. Did I write the request wrong?**

The request itself may be fine; check the API version first. The latest Anthropic SDK sends API version `2026-10-21` by default, and it does so through Amazon Bedrock too. On the `bedrock-runtime` endpoint, Claude models numbered 4.6 or lower, such as Claude Opus 4.6, don't support `2026-10-21`, and a request that sends it to them can return a 400 error.

For those models, install the last major SDK version from before that API version. In Python:

```bash
pip install -U "anthropic[bedrock]<2"
```

Rust is the exception, since it has no such earlier release. There you set the client's `anthropic-version` header to `bedrock-2023-05-31`.